# Troubleshooting: a structured outputs schema returns a 400 error

**Symptom:** The Claude API rejects a request that uses JSON outputs or a tool with `strict: true`. Both features enforce a JSON Schema and share the same limitations. Unsupported features return a 400 error with details, so start by reading the message. Some rules differ on Claude 5.5 and earlier models.

| Cause in the schema | What to do |
|---|---|
| `oneOf` | Replace it with `anyOf`. |
| `not` | Remove it. |
| `anyOf` beside `type` or `properties` in one schema object | Move those keywords into the branches. `title` and `description` can stay. |
| `allOf` whose schemas conflict, such as different `type` values | Resolve the conflict. |
| `allOf` with two or more schemas, one directly containing `$ref`, `anyOf` or `allOf` | Restructure so that no member directly holds those keywords. |
| `minimum`, `maximum`, `multipleOf` or another numerical constraint | Remove it. |
| An array constraint other than `minItems` of 0 or 1 | Remove it. |
| An external `$ref`, such as `'$ref': 'http://...'` | Bring the definition into the schema. |

Most SDK helpers can transform a schema that carries unsupported constraints.

**If the error names an unfamiliar keyword:** most keywords outside JSON Schema, such as OpenAPI's `nullable` or a custom `x-order`, are rejected by name. Look for them in Pydantic's `json_schema_extra`, Zod's `.meta()`, ArkType's `.configure()`, or an MCP server's schema that is sent as a strict tool.

**If the schema has a `pattern`:** check for backreferences (`\1`, `\2`), lookahead or lookbehind (`(?=...)`, `(?!...)`), word boundaries (`\b`, `\B`), and complex `{n,m}` quantifiers with large ranges. None of these is supported, and complex patterns might result in 400 errors.